**I assume opted-out people still show up in a Common Room contact-actions preview, or could at least go on a call list. Is that so?**

Neither is the case. According to the contact-actions skill in the Common Room plugin, contacts who have opted out are left out of every audience. They won't appear in previews, and they can't be enrolled in a sequence, added to a call list or exported. This differs from the skill's default exclusions for filter runs, such as customers and teammates, which Claude adds unless the seller says otherwise. The opt-out exclusion is stated as covering every audience.